**New to Claude Code here. How do I control the label and blurb that my custom output style shows in the menu?**

Use two fields in the YAML frontmatter at the top of the style's Markdown file. An output style is the set of instructions that shapes how Claude responds throughout a session, and `name` is what that style is called. Leave `name` out and Claude Code falls back to the file name. The `description` field holds text that describes the style. Both values appear in the picker that you reach by running `/config` in the terminal and choosing **Output style**. Neither field is required.

```markdown
---
name: Diagrams first
description: Lead every explanation with a diagram
---
```

In the terminal, style files are read at startup, so restart Claude Code after editing one during a running session.